The math-proof skills for Claude Code, `/math-proof:solo` and `/math-proof:siege` from Anthropic, are run in an empty working directory, with one directory per problem and one run at a time. The README's example looks like this, and `/math-proof:siege` is used likewise:

```
claude --model claude-opus-5-5 --effort high
> /math-proof:solo <the complete problem statement, or the path of a file holding it>
```

Output from `solo` goes under `./math-proof-solo/` and output from `siege` under `./math-proof-run/`. On finishing, the session says where `proof.md` is.